An issue key, such as `PROJ-123`, is one of two identifiers that most Jira Cloud REST API endpoints accept for an issue; the other is the numeric `id`. They differ in permanence. A key can change if the issue is moved between projects, whereas the numeric `id` is stable. The jira-api skill in `anthropics/claude-tag-plugins` records this among its cross-cutting notes, and paths like the one below mark the choice with `{keyOrId}`.

```
GET /rest/api/3/issue/{keyOrId}/worklog
```